**`rbac_group_id` filter on Get Artifact Activity**

The `rbac_group_id` filter of the Claude API endpoint `GET /v1/organizations/analytics/artifacts` restricts artifact activity to one RBAC (role-based access control) group. It accepts two id forms: the tagged id (`rbac_group_...`), which responses and the spend-limits API emit, or a bare group UUID. Matching uses time-of-usage attribution, so a user matches if they held the group at any point during the UTC day.

```
filter[]=rbac_group_id:{id}
```